A product manager for a budgeting app is reviewing a new release. The hover hint on the save icon merely repeats the icon's label, a long import shows a spinner with no words, and the welcome screen explains six features at once.

The ux-copy skill in Anthropic's Design plugin has a short guideline for each of these. Tooltips, the small hints attached to interface elements, should be "Concise, helpful, never obvious". Loading states should set expectations and reduce anxiety. Onboarding should use progressive disclosure, introducing one concept at a time.

Measured against those lines, his tooltip states the obvious and needs to add something helpful. The silent spinner needs text that tells the user what to expect from the wait. The welcome screen should present its features in turn rather than all together.